**Q: A colleague told me Anthropic's Regulatory Legal plugin is the one that checks marketing claims before a launch. Is that correct?**

No, that job belongs to the Product Legal plugin. Product Legal runs launch reviews against a company's internal framework, checks marketing claims for substantiation, and answers risk questions from teams across the business. Regulatory Legal looks at changes in the rules. It monitors regulatory developments, filters them to the team's materiality threshold, compares new rules against the team's policy library, and tracks gaps and comment deadlines. Product Legal and Regulatory Legal are two of the 12 practice-area plugins that Anthropic released for Claude, each of which packages common tasks for a specific legal role.